**Q: What do I say to kick off the full quoting workflow in Claude for Manufacturing?**

The skill for the full workflow is `rfq-to-quote`, and its description lists the phrases it is meant for: "run the RFQ chain," "take this RFQ all the way to a quote," "quote this end to end," and "quote this from the drawing." It is also meant to be used when someone names an inquiry and asks for the full workflow. An RFQ is a customer's request for quote. Memorizing the wording isn't necessary, since the plugin's README says you can describe what you need and the right skill picks it up.